Ingrid, a platform engineer, is moving a session bot from her laptop into a container on a server that has no speakers and no microphone. She needs audio to work there anyway.

The Zoom plugin's Video SDK guide in anthropics/knowledge-work-plugins treats this as a Linux-specific pattern. Headless environments such as Docker or WSL have no physical audio devices, and the guide's solution for the Zoom Video SDK for Linux is a virtual audio speaker together with a virtual mic. The speaker, which implements `IZoomVideoSDKVirtualAudioSpeaker`, receives audio. The mic, which implements `IZoomVideoSDKVirtualAudioMic`, sends it.

Ingrid applies three settings before joining the session:

```cpp
session_context.virtualAudioSpeaker = new MySpeaker();
session_context.virtualAudioMic = new MyMic();
session_context.audioOption.connect = true;
```

`MySpeaker` and `MyMic` are her own classes. A teammate who develops under WSL uses the same three lines.